**Q: I've published a dozen or so artifacts and want one local Claude Code session to keep an eye on all of them. I remember the cap being 10, so I'm out of luck, aren't I?**

Not anymore. Ten was the earlier limit, but Claude Code 2.1.299 improved artifact watching and raised it. A local session can now watch up to 25 published artifacts at once. A dozen fits within that number on 2.1.299, while a version from before that change would still hold a session to 10.